**Q: What if I ask outright, "can you make me a Canva version of the Jun 5 email?" Does an explicit request change what social-content-engine does?**

An explicit request does not change the rule. The social-content-engine skill in Anthropic's small-business plugin tells Claude to redirect instead of generating the design. Claude is to explain why emails stay text-only, suggest building the design in Canva yourself, and offer help with the copy. The skill's gotchas file supplies the wording: "This skill keeps emails as text-only because the Canva email path produces placeholder graphics. If you want a Canva-designed email, build it directly in Canva and I can help you write the copy here."